A surf-forecast app has a saved tide agent with its own MCP server and a carefully chosen model. Its lead agent also needs throwaway helpers to summarize individual beaches, and the developer asks which tools each sort of helper will have.

Claude Managed Agents (beta) has two kinds of agent, and either can be a subagent or run in a workflow. A predefined agent is one that was already created and is listed in the `multiagent` block. It uses its own model, system prompt, tools, MCP servers and skills, which suits the tide agent.

An inline agent is not saved. The session's agent, or a workflow, defines it when handing out the work, and it uses the model, tools, MCP servers and skills of the agent that the session runs. The beach summarizers get the lead's setup. These settings belong to the `multiagent_20261001` type, which is unavailable on Amazon Bedrock.